Typing `/` in the message box is how you pick a skill yourself in Claude Science, the set of research plugins available in Claude. You type the slash and then select the skill you want. A skill is a set of instructions that Claude loads when a task calls for them, so the manual choice is optional: Claude can also load a skill without being told when your request needs one.